Ask Aya, the AI support tool that the National Domestic Workers Alliance (NDWA) built on Claude for nannies, house cleaners, and home care workers, has two beta results reported in Anthropic's customer Q&A with NDWA. Among beta testers, 93% acted on Ask Aya's advice. The Q&A also reported that 25% negotiated increases in compensation.